When a contract sits in the renewal register with no renewal date, it was entered by hand and a person has to supply the missing date, because renewal dates are extracted during contract review and not by the tracker. Cancelling contracts and choosing whether to renew are also left to people: the tracker only brings up the deadline and the business owner so the team knows when a decision is due. These are the declared boundaries of renewal-tracker, a skill in the commercial-legal plugin of Anthropic's claude-for-legal repository.